**Briefing: Claude for a sales organization, from rollout plan to daily work**

**Planning the rollout.** Revenue leaders who want to deploy Claude across a sales organization are the audience for Anthropic's guide "Building an AI-native revenue organization." The guide goes through the setup decisions, lays out a three-phase rollout plan, and supplies an ROI (return on investment) measurement framework.

**A plugin for sellers.** Anthropic introduced its Salesforce in Claude plugin in an article called "Bringing Salesforce into Claude." According to Anthropic, the plugin lets sellers do four things:

- research companies
- prepare for calls
- review pipeline, meaning the deals in progress
- draft updates for the CRM, the customer relationship management system

**One leader's use of Claude Cowork.** Travis Bryant heads US Mid-Market GTM (go-to-market) at Anthropic and runs a book of 4,000 accounts. He has described three jobs that he does with Claude Cowork. Two of them are customer briefs and weekly forecasts. The third is a territory scoring that covers all 4,000 accounts and finishes overnight. That scoring used to take cross-functional teams hundreds of hours.

**How the three differ.** The guide concerns an entire sales organization and how to measure the return on a rollout. Salesforce in Claude is a tool for sellers' research, call preparation, pipeline review and CRM drafting. Bryant's description is one Anthropic sales leader's account of his own work in Claude Cowork, and the hundreds-of-hours comparison applies to his territory scoring.